**Which typed params do I import to hand Claude citable snippets in Python?**

*First week with the Anthropic Python SDK. No tools involved, just snippets plus a question.*

Import `SearchResultBlockParam` and `TextBlockParam` from `anthropic.types`. In a Messages API request, fill the user message's `content` list with one or more search result blocks, then finish with a text block holding the question:

```python
from anthropic import Anthropic
from anthropic.types import TextBlockParam, SearchResultBlockParam

client = Anthropic()

response = client.messages.create(
    model="claude-opus-5-6",
    max_tokens=1024,
    messages=[
        {
            "role": "user",
            "content": [
                SearchResultBlockParam(
                    type="search_result",
                    source="kb://article-1234",
                    title="Office Hours",
                    content=[
                        TextBlockParam(
                            type="text",
                            text="The help desk is open 9am to 5pm on weekdays.",
                        )
                    ],
                    citations={"enabled": True},
                ),
                TextBlockParam(type="text", text="When can I reach the help desk?"),
            ],
        }
    ],
)

print(response)
```

Each result needs `type`, `source`, `title` and `content`, and `content` accepts text blocks only. Keep `citations={"enabled": True}`, because citations are disabled by default, and give every search result in the request the same setting.